An agency builds support agents for several retail clients and keeps each client in its own Claude Console workspace. A developer is about to set up a route to one client's private order-lookup MCP server and wants to be sure it lands with that client's resources.

MCP tunnels on Claude Platform, in research preview with access by request, are workspace-scoped. A new tunnel belongs to whichever workspace is currently selected in the Console, so the selection has to be right before creation.

The developer opens the MCP tunnels page at `platform.claude.com/workspaces/default/resources/mcp-tunnels`, chooses the client's workspace in the workspace picker in the sidebar, and only then clicks **New tunnel**. Creating the tunnel requires the organization's admin role; the developer role alone can view tunnels but not change them.